The prompt inside `assess_risk_level`, Anthropic's Python example of risk-graded content moderation on the Claude API, asks for ONLY a JSON object, free of markdown formatting and code fences. Its f-string specifies three fields:

```
{{
  "risk_level": <Numerical field denoting the risk level>,
  "categories": [Comma-separated list of violated categories],
  "explanation": <Optional. Only include if risk level is greater than 0>
}}
```

Once the reply is parsed into `assessment`, the function indexes `assessment["risk_level"]` and `assessment["categories"]` directly. The third field may be absent, and it is fetched with `assessment.get("explanation")`.